Claude Duet leaves app connections in your hands: you start every connection yourself, and you can disconnect any app at any time. Disconnecting stops Claude Duet from accessing that app from that point on. It doesn't remove what was already learned, because memory of past information from earlier conversations is kept. Access is managed in your Claude settings. Claude Duet is a research preview of Claude for invited users on Pro, Max, and Ultra plans.